Server-side request forgery through the proxy of a Claude Enterprise MCP tunnel is guarded against by narrowing what the proxy may connect to. Work out the tightest IPv4 ranges that include all of your routed servers. Once listed, they take the place of the default private ranges. In the Helm `values.yaml`, the ranges go in `allowed_ips`, under an `upstream` key that you add next to `routes`:

```yaml
gateway:
  config:
    routes:
      search: http://10.0.12.7:9000
    upstream:
      allowed_ips:
        - 10.0.12.7/32
```